Nadia, a freelance mobile developer, asked for a review of her changes and then had to scroll past the whole investigation to get back to her own thread. She also preferred that long research runs begin only when she asked for one.

Claude Code 2.1.218 changed both behaviors. The `/code-review` command now runs as a background subagent, a separate agent working outside the main conversation. As a result, review work no longer fills the conversation, and stacked slash commands stay its review target.

Research became opt-in in the same release. `/deep-research` starts only when invoked manually, and Claude no longer launches it on its own. When Nadia wants a deep investigation on 2.1.218, she types `/deep-research` herself; otherwise it doesn't start.